"In order to access this model, your organization or Workspace must have data retention enabled." A Claude API error along these lines means the request came from a Workspace that has data retention off and targeted a model that needs 30-day retention. Anthropic calls such models Covered Models, and Claude Fable 5.1 is an example. In a zero data retention organization, the fix is to turn on retention for that Workspace in the Claude Console.